**Questions and answers about the Build Once AI Pages plugin**

*What does the plugin do?*
Build Once AI Pages, which appears in the Claude marketplace, takes web pages from an AI and both publishes and hosts them. Its listing describes the process as one step that ends with the content online, at its own address and ready to share.

*What kinds of content does it put online?*
The listing names two: an HTML page, or a small static site.

*Can a page be changed after it goes live?*
Yes. The listing says that a published page can be updated, and that the update happens at the same address.

*Is publishing permanent?*
No. Alongside updating, the listing offers the option of taking a page down at a later time. Its sentence on both points reads, "Update it at the same address or take it down later."

*What comes with the plugin?*
It has two parts. One is the Buildonce connector, the component that links to an external service, and the other is a skill named publish-and-host.

*Which address does the connector use?*
Buildonce connects to mcp.buildonce.ai.

*How is it added?*
The marketplace page for Build Once AI Pages, at claude.com/marketplace/plugins/build-once-ai-pages, carries an "Add to Claude" link that opens in a new tab.